A real-estate listings app scores well in testing, yet users report weaker descriptions than the tests suggest. Months ago, the developer wrote the evaluation script by copying the Claude API call out of the app into a separate file. The app's prompt and tools have changed since then, and the copy has not.

An eval's configuration should match production. To find the drift, he diffs five things in the eval against what actually ships: the system prompt, the tool definitions, the model version, the sampling parameters, and the scaffolding around the call.

Updating the copy is not the real fix. The eval runner must call the app's real entry point, the same code that production uses to reach Claude. A re-implemented call silently measures a different setup, so its scores describe something other than the shipped product.